**What actually is Claude Duet, and does it wait for me to give it instructions?**

Claude Duet is Anthropic's proactive agent for work, and it comes as a standalone app. It doesn't wait for instructions. Throughout the day it checks the tools you've connected, such as your email and calendar, and picks up tasks on its own. It might propose a time for your next client call, build a slide deck you've been putting off, or prototype a website update from a meeting transcript. It can also tee up drafts in the apps you use, and you stay in control of what gets sent.